Mei, a solutions consultant, needs a short checklist for clients who ask which Claude model to use. Anthropic's article of July 24, 2026 on model choice recommended four questions.

How hard is the task? If it typically takes a lot of time, involves multiple steps, or is previously unsolved, a more capable class is appropriate.

What are the latency needs? For high-frequency customer-facing workloads, Sonnet is often the best choice.

What are the access constraints? Mythos is only available to organizations under Project Glasswing, and not all organizations make all model classes available to all roles.

What are the unit economics? Higher production volumes may suit lower classes, particularly if evaluations show those tasks are completed satisfactorily. Models are priced differently per token, and price-per-task varies with capabilities and effort level.